# Worked example: ChatAndBuild's token claim for Japanese

ChatAndBuild, a no-code app development platform built with Claude, reported a finding about language and tokens in Anthropic's customer case study. Users working in dense languages like Japanese, the company said, could express complex application requirements in 40-60% fewer tokens than the English equivalents. The case study does not name the Claude model version behind the finding.

**Step 1: start from the English description.** CEO Christel Buchanan's illustration uses a requirement that takes 200 tokens to describe in English.

**Step 2: apply the reported range.** A 40% reduction from 200 tokens leaves 120, and a 60% reduction leaves 80. The reported range therefore implies 80 to 120 tokens.

**Step 3: compare with Buchanan's estimate.** She said the same description "might only require 80-100 tokens in Japanese due to the language's information density." Her figures amount to a saving of 50% to 60%, the upper part of the range, and the word "might" marks them as an illustration.

**Step 4: follow the argument to cost.** The case study argued that this efficiency gives non-English speakers a built-in economic advantage. When each requirement uses fewer tokens, the same cost buys longer conversation histories, more complex context and richer agent training.

**Related work.** At the time of the case study, ChatAndBuild was developing a Language-Optimized AI Development Suite. Its purpose was to help developers automatically optimize prompts and agent training across languages so as to maximize capability per token. It was described as in development, not as released.